`httpx2.Client(transport=httpx2.MockTransport(handler))` is the 1.x form of a transport-level test fake for the `anthropic` Python SDK, with `handler` typed `httpx2.Request -> httpx2.Response`. Getting there from 0.x takes only swapping `httpx` for its fork `httpx2` in the import. The process-wide `httpx2.alias_httpx()` call, which tools that patch `httpx` depend on, is unnecessary for this kind of fake.

```python
import httpx2
from anthropic import Anthropic

def handler(request: httpx2.Request) -> httpx2.Response:
    ...

client = Anthropic(
    http_client=httpx2.Client(transport=httpx2.MockTransport(handler)),
)
```